An administrator who needs Claude Desktop to leave out the beta value `per-turn-control-2026-07-01` can do so with an existing managed setting. The release of 2026-12-15, v19.28495.1 (also covering 19.28495.0), added that value to what is omitted when the setting is turned off. The setting is `toolSearchEnabled`, and the value that has this effect is `false`.